Deadline callers and finish-time jobs are separate categories in the `/claude-api latency-optimize` workflow, although both are Claude workloads with a time limit. For a machine caller with a deadline, the usual measure is the whole call at a high percentile, compared against that deadline. For a job with a finish time, it is the wall-clock time of the entire job, taken at the concurrency that production uses. The first looks at slow individual calls, and the second looks at the job as a whole.